**Offboarding from claude.ai: is there an API to find someone by email and remove them?**

*When a person leaves, all I have is an email address. We're a Claude Enterprise organization.*

Yes. On July 14, 2026, the Admin API added user management for Claude Enterprise (claude.ai) organizations, released in beta for all of them. For offboarding, it let you look up a member by email address and remove members, and it let you withdraw an invite if the person never joined. The same release also covered listing members, changing a member's role, sending invites, managing groups and their membership, and reading custom roles. Custom roles were listed for reading only. Member and invite requests took no beta header, while group and custom-role requests required `anthropic-beta: ce-user-management-2026-07-13`.